`result.type` tells a Claude Managed Agents (beta) client how a dynamic workflow run ended. The `result` object arrives on the `workflow_run.status_ended` session event, next to the `workflow_run_id` that says which run it describes. A dynamic workflow run is one execution of a workflow the agent wrote to handle work with many pieces. With the Python SDK, a stream handler can log both values:

```python
for event in stream:
    match event.type:
        case "workflow_run.status_ended":
            print(f"Run {event.workflow_run_id} ended: {event.result.type}")
```

The separate `workflow_run.error` event is not a run's end.